Seeing what Claude has cost and managing how it is billed are separate jobs on Claude Platform on AWS, the Anthropic-operated Claude service accessed with an AWS account. A developer who wants to review spending, usage figures, or the organization's workspaces opens platform.claude.com, which is the Claude Console. Someone who instead needs to manage the subscription or its billing goes to AWS Marketplace.